**Structured outputs in the Claude API**

An application that reads JSON needs the same field names in every reply. A prompt alone does not guarantee that. A calendar app that asks Claude Opus 5 in plain words for an event's name and date might get a field called `name` in one reply and `title` in the next. The remedy has three steps: list the fields in a JSON schema, send the schema with the API request, and then confirm that Claude finished writing the reply.

The Claude API feature behind the second step is called structured outputs. The schema travels in the request's `output_config` parameter. With Claude Opus 5 (`claude-opus-5`), a finished reply follows the schema. On models later than Claude 5.5, the reply might not follow it, so the `stop_reason` value in the response has to be checked before the JSON is used.

A JSON schema describes the fields that the app wants and the type of value each holds. This Python dictionary fits the calendar app:

```python
EVENT_SCHEMA = {
    "type": "object",
    "properties": {
        "name": {"type": "string"},
        "date": {"type": "string"},
    },
    "required": ["name", "date"],
    "additionalProperties": False,
}
```

Besides `"type": "object"`, the schema has three main parts. The `properties` part names each field and gives its type; a true-or-false field would use `{"type": "boolean"}`. The `required` part names the fields that must appear in every reply. The `additionalProperties` part is set to false, written `False` in Python, so that Claude adds no fields of its own. The API requires that last setting in a structured outputs schema.